One table of every export file, headed "confirm or correct each line", tends to draw a single "looks fine," and that reply confirms none of the files. Claude for Manufacturing forbids such a table during setup and has Claude ask about each file separately. Until a file is confirmed, its identity goes unrecorded: it remains inferred, carries an unconfirmed mark and is added to the gaps list. The exception is a user who asks to approve the rest together, whose yes counts after Claude displays the remaining list. This rule is in Step 3 of the `onboarding` skill.